Among Zoom Team Chat's Shared Spaces endpoints, all but one have an `:admin` scope in the granular OAuth scopes reference that comes with the Zoom plugin in Anthropic's knowledge-work-plugins repository. Listing the channels in a shared space has two listed scopes, but moving those channels has just one:

```
team_chat:read:list_shared_space_channels
team_chat:read:list_shared_space_channels:admin
team_chat:update:shared_space_channels
```

The exception is "Move shared space channels", which uses the last scope shown.